**I'm putting a "top products" slide in front of the board. If QuickBooks product detail covers only a sliver of revenue, is it really that misleading to use it without a caveat?**

Yes, according to the QuickBooks report traps file in Anthropic's Small Business plugin. It says that a margin analysis, a price recommendation or a board-facing "top products" section built on 4% of revenue, while implying that it describes the whole company, is the same error as reporting a 100% gross margin, "arriving by a different door." The 4% comes from the file's example ledger, where product detail was USD 36,587.65 against USD 971,794.04 of quarterly income. The plugin's skills are told to state the share covered before drawing any conclusion.